The kind of work decides which product to open under a Team or Enterprise subscription from Anthropic. For development tasks and coding workflows that run in a terminal, the fit is Claude Code. For writing, doing research, analyzing material or collaborating across teams, the fit is Claude, used through its web, desktop or mobile apps. Both sit under the same unified subscription.